**The `user` message in a vision request**

A message with `"role": "user"` carries both parts of the request in Anthropic's vision example for the Claude Messages API. Its `content` is an array of two content blocks. The image block comes first, and a text block with the question follows it:

```json
{
  "role": "user",
  "content": [
    {
      "type": "image",
      "source": {
        "type": "url",
        "url": "https://platform.claude.com/docs/images/vision-example.jpg"
      }
    },
    {"type": "text", "text": "What is in the above image?"}
  ]
}
```

No second message is used for the question.